**Claude Enterprise seats in Claude Code**

A Claude Enterprise seat gives a Claude Code user a pool of usage that comes with the organization's plan. Signing in with the seat happens through Claude Desktop, or in the terminal with this command:

```
/login
```

The pool resets on a rolling window. Once it is used up, Claude Code displays a "limit reached, resets at *time*" message. Until that point, people on an Enterprise seat generally have no need to think about tokens, the units in which model usage is counted.